**Q: I'm a TypeScript developer and most of my Supabase time goes to debugging and schema changes. Does Claude's Supabase connector help with that day-to-day work, or is it only for running queries?**

It goes well beyond queries. According to its Claude marketplace listing, the Supabase connector lets you access real-time logs for debugging, generate TypeScript types for your schema, create and apply database migrations, and manage development branches. You do these things through natural language commands. For example, you might ask Claude to create a migration that adds a column, apply it, and then generate TypeScript types that match the updated schema.